**Store changed, sandbox deleted: the file is written back**

The conflict row "Changed / Deleted" describes a memory that received a change in the store while the agent deleted its file in the sandbox, both since the previous sync. In a Claude Managed Agents self-hosted sandbox (beta), for a store attached with `access: "read_write"`, the worker that syncs the store writes the store's version into the sandbox again at the next sync. The agent's deletion is lost. The agent receives no notice, and the sole trace is a warning in the worker's log.